**Q: Our MCP servers are named by several teams, and some names have dots, accented letters, or run quite long. Before migrating to Claude Opus 5.6, how should I audit them?**

Sort them into two groups. Short names made only of ASCII letters, digits, hyphens, and underscores, such as `example-mcp`, work with the MCP connector on Claude Opus 5.6 unchanged, so you can skip those.

For every other name, send a test request to Claude Opus 5.6 that uses the server under that name. If the request fails, read the 400 error, because it gives the naming rules. Testing matters because the model rejects some server names, such as `localhost:8080` with its colon, and a request that works on your current model can fail after you change the model ID.